The web fetch tool is supported in the Message Batches API on Claude Platform, so requests submitted in a batch can let Claude retrieve the full content of webpages and PDF documents. Calls to the tool from a batch are priced the same as web fetch calls in regular Messages API requests. On the Claude API, web fetch has no additional charge beyond standard token costs for the fetched content that enters the conversation context.